**Postmortem: a PHP deploy that broke message building after the Claude SDK upgrade**

*Summary.* A support-ticket summarizer moved to the Claude PHP SDK release that uses API version `2026-10-21`. In that release each message role has its own class: `UserMessageParam`, `AssistantMessageParam`, and `SystemMessageParam`. Four lines written for the old single class failed at runtime.

*Failure 1: argument order.* The prompt builder contained this call:

```php
MessageParam::with('Hello, Claude', 'user');
```

`MessageParam::with()` and `BetaMessageParam::with()` still exist and hand back the class that matches `role`, but `role` is now the first parameter. The old order threw `UnhandledMatchError`, and PHPStan had raised no warning. Had `content` been a list, or `role` an enum case, the same mistake would have produced a `TypeError`. Calls that used named arguments were unaffected.

*Failure 2: a type declaration.* `function send(MessageParam $message): void {}` threw a `TypeError`, since no object is a `MessageParam` any longer. Return types that name it fail in the same way.

*Failure 3: a missing method.* `MessageParam::fromArray()` threw "Call to undefined method", as `(new MessageParam())->withContent()` also does. Both methods belong on the role classes, which set `role` themselves.

*Failure 4: an enum case.* A `Role` case passed to `withRole()` caused a `TypeError`, because the method accepts only the string. The line was trying to turn a user message into an assistant message, which now requires building the other role's class.

*Fixes shipped.*

```php
UserMessageParam::with('Hello, Claude');

function send(UserMessageParam|AssistantMessageParam|SystemMessageParam $message): void {}
```

*Follow-up.* Array messages whose `'role'` is a `Role` case kept working, but PHPStan reports them, so the team replaced those cases with strings.